**Q: I'm new to the Code tab in Claude Desktop. I used Rewind and the chat went back, but my files kept all of Claude's edits. Is that a bug?**

It may be your organization's policy. Claude Desktop v7.37095.0 (2026-11-24) changed local Code sessions to save no file snapshots where `fileCheckpointingEnabled` is `false` in Claude Code's managed settings. In that case Rewind restores only the conversation, which matches what you saw.

The setting that causes this looks like the following:

```json
{
  "fileCheckpointingEnabled": false
}
```

Ask whoever maintains Claude Code's managed settings for your computer whether the key is `false`. While it is, don't rely on Rewind to undo file changes in a local Code session.